**When compaction is unavailable in Claude Code**

Compaction is not possible in Claude Code while the conversation consists of a single exchange, so it cannot be used to deal with an overlong prompt in that situation. Two request errors describe the case. One reads `Prompt is too long · this conversation is a single exchange`, and the other reads `A single-exchange conversation cannot be compacted`.